**The life of one thinking block on the Claude API**

A thinking block holds the reasoning Claude produces before it answers or calls a tool. Its accounting changes at each stage of a conversation, so it helps to follow a single block. A turn here can span several requests, as it does in a tool loop.

*Stage 1: generation.* While the current request produces the block, its tokens are billed as output. They count toward `max_tokens` and occupy the context window.

*Stage 2: the tool result goes back.* The application returns the block along with a tool result, and the turn is still in progress. The block is now billed as input and no longer counts toward `max_tokens`, though it still fills part of the window. This request is also the moment the history enters the prompt cache, thinking included. The block itself cannot carry `cache_control`; it is cached as part of the content that precedes a later breakpoint.

*Stage 3: a cache read.* Each time the block is read from the cache, it counts as input tokens, even though the developer is not shown it again. Long thinking can take more time than the 5-minute cache lasts, and the 1-hour cache duration keeps hits in that situation.

*Stage 4: a new user message.* What happens next depends on the model. Claude Opus 4.7 keeps thinking from earlier turns, so the block stays in the window, is billed as input and stays outside `max_tokens`. Retention allows cache hits across the conversation and does not hurt model performance. Claude Haiku 4.5 keeps only the turn in progress, so a user message that isn't a tool result strips the block. From then on it takes no window space, has no bearing on `max_tokens` and is not billed.